**Showing your own video in the Zoom Video SDK for Web**

To send and display their own media, a participant's app starts video and audio on the media stream, then looks up the local `userId` through `client.getCurrentUserInfo()`. Putting the picture on the page requires a DOM element, which the app must append itself. In the example from the partner-built Zoom plugin's video-sdk skill (Anthropic's knowledge-work-plugins repository), the Zoom Video SDK for Web method that returns that element is `stream.attachVideo()`.

```javascript
await stream.startVideo();
await stream.startAudio();

const currentUser = client.getCurrentUserInfo();
const myVideoElement = await stream.attachVideo(
  currentUser.userId,
  VideoQuality.Video_360P
);
document.getElementById('my-video').appendChild(myVideoElement);
```